The `ant` CLI, Anthropic's command-line tool, has no client to construct for Claude Platform on AWS. Once `AWS_REGION` and `ANTHROPIC_AWS_WORKSPACE_ID` are both set, its commands go to that platform, with `ant beta:worker` as the exception. A missing workspace ID does not throw an error in the CLI, so the setup should be confirmed:

```
ant auth status
```